**I deleted a conversation in Claude, so whatever it memorized from that chat is gone too, isn't it?**

It isn't. Memory entries that Claude generated from a conversation remain after the conversation is deleted, and that holds when the deletion happens under a retention period as well. To get rid of them, delete the individual memories yourself, which you can do while memory is on. Go to Settings > Your Claude and select "Manage" next to Your memory (Settings > Memory in the older layout).

Two related points on data handling: your saved memory is part of your data exports, and Enterprise data retention policies cover chat search and incognito chats.